A growing number of editors is what moved one Anthropic marketing team's prompt from a shared Google Doc, where it began, to GitHub. As of August 24, 2026, the instructions took the form of a markdown file that colleagues ran for the segments they cover. The file drives the personalized weekly digest for sales reps that field marketer Adam Ward created with Claude Code.